The watchlist skill in the partner-built Common Room plugin (GitHub repository anthropics/knowledge-work-plugins) finds champion moves in the results of its `memberJobChangedAt` contact query. Champions are the contacts a seller chooses to track, such as those tagged "Champion". In each result, `previousCompany` gives the old company and `currentCompany` gives the new one. The skill keeps the name, previous company, new company and domain, new title and `jobChangeDate`, and it tells Claude never to infer a move from a title alone.